**Q: Our team is thinking about using the Harvest plugin in Claude. I'm assuming a regular member can't use it to peek at a colleague's hours or at money figures they're not supposed to see. Am I right?**

Yes. The Harvest plugin for Claude acts as the signed-in person, and it only sees or changes what that person's Harvest role and permissions allow. A member therefore cannot read another member's time through the plugin, and cannot read a money figure that their role hides. The same limit covers both directions: what the plugin can view and what it can modify follow the role and permissions of whoever is signed in to Harvest.